**The `traces` object of a telemetry destination**

`traces` is an object on a destination returned by the Claude API's List Telemetry Destinations endpoint (`GET /v1/organizations/telemetry_destinations`). In the example response it holds four fields: `content_mode`, shown with the value `"metadata_only"`; `enabled`, shown as `true`; `endpoint_url`; and `max_content_bytes`, shown as `0`. Its `endpoint_url` is a separate field from the destination's top-level `endpoint_url`.

```json
{
  "traces": {
    "content_mode": "metadata_only",
    "enabled": true,
    "endpoint_url": "endpoint_url",
    "max_content_bytes": 0
  }
}
```